`RUST_LOG=anthropic=debug` is the setting to run your program with when you want the Anthropic Rust SDK (in beta) to show each request it sends to the Claude API and each response it receives. The SDK writes its logs through the `tracing` crate, so the setting goes together with a second step: your program adds a subscriber, and `tracing_subscriber::fmt::init()` is one that works for this.

```rust
tracing_subscriber::fmt::init();
```

Then start the program with `RUST_LOG=anthropic=debug` set.